The playground skill, provided by Anthropic's Playground plugin for Claude Code, includes four templates for common playground types. A playground is a self-contained HTML file with controls, a live preview and a prompt to copy. The templates are named design-playground, data-explorer, concept-map, and document-critique.